Silencing a deployment's schedule in Claude Managed Agents (beta) does not have to be permanent or block on-demand use. A scheduled deployment runs an agent on a cron schedule, and there is a reversible state in which those scheduled triggers are suppressed while a developer can still start runs by hand. Calling `POST /v1/deployments/{deployment_id}/pause` puts the deployment into that state. The operation is PauseDeployment, exposed as `client.beta.deployments.pause` in Python and TypeScript.